**Handover checklist for a Claude Opus 5.5 integration**

Use this list when an application built on Claude Opus 5.5 passes to a new maintainer. The model is legacy but still available, and Claude Opus 5.6 is the current Opus model.

**Record the model string and the platform.** Write down the exact ID in use. It is `claude-opus-5-5` on the Claude API, Microsoft Foundry and Claude Platform on AWS, and `global.anthropic.claude-opus-5-5` on Amazon Bedrock (bedrock-runtime). Give the new owner the link to https://platform.claude.com/docs/en/about-claude/models/model-ids-and-versions, where the workings of model IDs, aliases and pinned snapshots are laid out.

**State the retirement outlook.** Claude Opus 5.5 will be retired no sooner than September 22, 2027. Treat that date as the earliest possible retirement, and point the maintainer to the Model deprecations page at https://platform.claude.com/docs/en/about-claude/model-deprecations. That page pairs lifecycle status with retirement commitments and covers all Claude models, so it also serves for any other model the application calls.

**Attach the safety reading.** A maintainer who is new to the model may ask how it was tested. The answer is in the Claude Opus 5.5 system card, which holds the safety evaluations: https://www.anthropic.com/claude-opus-5-5-system-card.

**Include the prompt used in Anthropic's apps.** A system prompt is the instruction text supplied to a model for a conversation. If the maintainer plans to try ideas on claude.ai or in the Claude apps, have them first read the system prompt Claude Opus 5.5 runs with there, at https://platform.claude.com/docs/en/release-notes/system-prompts/claude-opus-5-5.

**Note one setting that cannot be changed.** Adaptive thinking, in which the model decides how much to think, is always on for Claude Opus 5.5. Thinking depth is controlled with the effort parameter, whose default on the Claude API is `medium`.